**Four environment calls compared: look, fetch, freeze, remove**

Nothing cleans up a Claude Managed Agents (beta) environment automatically. This reusable sandbox configuration, which sessions reference by ID, persists until you archive or delete it. The Python SDK offers four calls for housekeeping, two that read and two that retire.

| Goal | Call | Result |
| --- | --- | --- |
| See what exists | `client.beta.environments.list()` | Lists environments |
| Inspect one | `client.beta.environments.retrieve(environment.id)` | Returns that environment |
| Stop further use | `client.beta.environments.archive(environment.id)` | Read-only, no new sessions |
| Remove it | `client.beta.environments.delete(environment.id)` | Deletes the environment |

Consider a quarterly cleanup in which an environment named `python-dev` appears to be unused. A cautious order inspects first and then blocks new sessions:

```python
environments = client.beta.environments.list()
env = client.beta.environments.retrieve(environment.id)

client.beta.environments.archive(environment.id)
```

Here `environment.id` is the ID of the `python-dev` environment. After the archive call, it cannot be edited, and code that tries to start a session with it can no longer do so. Archiving suits a configuration that should stop being used. Deleting suits one that has no further purpose:

```python
client.beta.environments.delete(environment.id)
```

None of the four calls supplies a history of edits, since environments are not versioned. Archiving an environment that was updated twenty times does not tell you how it looked during a session that ran after the fifth update. Teams that update an environment frequently should maintain a change record of their own, so each session can be matched to the configuration it ran with.